**I'm guessing I'd have to upload my PDFs into the conversation each time I want Claude to work on them with the PDF.net plugin. Right?**

No. According to its listing in the Claude marketplace, the PDF.net plugin connects directly to your pdf.net library, which is the collection of files you keep in pdf.net. The listing puts it this way: "Your pdf.net library connects directly — no re-uploading every time." It also says the library stays connected, so files are "one message away." A contract already sitting in your pdf.net library, for example, can be reached by asking for it in the chat.